**Q: What goes into the relationships part of the sales tear sheet in the S&P Global plugin, and what happens when there is no data for it?**

The tear-sheet skill in the S&P Global plugin, which lives in the anthropics/financial-services repository on GitHub, has a Sales/Business Development template for briefing a sales team before a client meeting. Its Key Relationships & Ecosystem section consists of four labeled lists: Customers, Vendors / Technology, Partners and Competitors. Each list holds 3-5 names, and each name comes with a one-line descriptor. When relationship data isn't available for the prospect, the skill tells Claude to note "Relationship data not available" and move on to the rest of the document.